# Help desk reference: items missing in Claude Desktop after moving to Claude Enterprise

These answers apply to users whose Claude Desktop work migrated from a cloud provider to Claude Enterprise.

| Report | Response |
|---|---|
| A session or project has no folder | The files haven't moved. Attach the folder again. Should Claude refuse it, find out from IT which folders are allowed and move the files into one. |
| A scheduled task asks to use a tool | Choose **Allow for all scheduled runs**. |
| macOS asks about Documents at sign-in | Grant access so that scheduled tasks can migrate. |
| A skill isn't in **Plugins** or **Customize > Skills** | Click **Import…** in **Settings > Privacy > Import**. |
| Instructions or notes are absent | On the same page, click **Add instructions** for each set and **Add to memory** until **Notes from Cowork** disappears. Memory must be on for the notes. Claude may omit notes about how it should respond, which the user then adds to their instructions. |
| Remote connectors or a marketplace are gone | Set them up again. |
| Plugins aren't installed, or lack credentials | Install them in **Plugins** or **Customize > Plugins**, whichever the sidebar offers, and add the keys or sign-ins that plugins and extensions need. |

**Windows only: a folder ignored without a message.** A migrated project may list a folder located in the Claude app's own data folder. Claude excludes it from all of the project's sessions and says nothing. Open the project and hold the pointer over each folder name under **Context**. A path containing `cowork-user-files\Projects` marks the problem. Add the folder you want under **Context**, move any files over, and take the incorrect folder out of the project.